**What has to happen between finishing my code and getting a Computer Use Demo pull request through review?**

Five steps make up the pull request process for the Computer Use Demo in Anthropic's anthropics/claude-quickstarts repository. Start by updating documentation as needed, then add tests for any new functionality. The third step is to ensure that all checks pass, and there are four of them: all tests, Ruff linting, type checking and the pre-commit hooks. After that, request review from the maintainers. Finally, address the feedback that comes back from the review. The project runs tests with `pytest`, lints with `ruff check .`, and uses Pyright for type checking.